**Don't put the API key in the form**

Ravi's deployment server needs a hosting provider's API key before it can publish a site. His quick fix is a pop-up form in the assistant with a text field labelled "Paste your key."

The Model Context Protocol (MCP) forbids that. The pop-up is form mode elicitation, in which the client collects structured data from the user for the server. Under protocol version `2026-07-28`, servers must not use form mode to request sensitive information such as passwords, API keys, access tokens or payment credentials.

Those interactions belong in URL mode, where the server provides a URL for the user to open. The data stays out of band, so it never passes through the client or the LLM context. Ravi moves key entry to a web page and uses URL mode, after checking that the client declared it:

```json
"elicitation": { "form": {}, "url": {} }
```

If URL mode wasn't declared, his server returns a `MissingRequiredClientCapabilityError`.